The `read:analytics` scope is the permission carried by a key for the Claude Enterprise Analytics API, the interface for pulling an organization's usage and cost data programmatically. The organization's Primary Owner is the person who can create such a key, and the place to do it is Organization settings > API.